Ingrid works in her terminal all day and is running a long legacy migration there. She would like to watch how it is going, review rules and sign off from the same place.

Version 1.0.0 of the code-modernization plugin for Claude Code included a live progress pane for this. Two conditions came with it in the changelog: the pane was in early access, and it was for the terminal. It shows four things: the estate map, the rule review deck, the sign-off dialog and the proof at a glance. The estate is the whole body of code under work, and the proof is the plugin's check that new code behaves like the old. Ingrid's terminal setup fits the pane, with the early-access label as the caveat.